**Requested scopes** lists what Claude asks the authorization server for when a member signs in to an MCP server through an MCP tunnel in Claude Enterprise. The field is part of the connector's **Tunnel OAuth configuration** setting, and it separates scopes with spaces:

```
openid docs:read docs:write offline_access
```

Check the authorization server's metadata for `offline_access`. If the metadata lists that scope, include it so that members stay connected.